Did the key itself fail, or did it merely lack permission? An integration with the Claude Compliance API can answer that from the status code. If the credential has the form `sk-ant-api01-...` (a Compliance Access Key) or `sk-ant-admin01-...` (an Admin API key) and the API cannot authenticate it, the response is 401 Unauthorized, typed `authentication_error`. If the API accepts the key but its scopes are wrong for the endpoint, the response is 403 Forbidden. Error-handling code should branch on the status and `error.type`, because message strings might be reworded over time.